"Write up the review and I'll post it for everyone," a contracts manager types after legal finishes with a reseller agreement. She means the company-wide mailing list.

Naming an audience like that triggers the destination check in the stakeholder-summary skill, which belongs to the commercial-legal plugin in Anthropic's claude-for-legal repository and turns contract reviews into business summaries. Before producing output, Claude is told to check where it is going. If the user has named a destination, such as a channel, a distribution list, a counterparty or "everyone", the skill has Claude ask whether that destination is inside the privilege circle, the group within which the document's legal protection holds.

The reason, according to the skill, is that public channels, company-wide lists, counterparty or opposing counsel, vendors, and clients (for work product) waive the protection. Her company-wide list is among those.